`prefix` in the `secret_store` section reserves a name prefix in your secret manager, under which a self-hosted Claude Managed Agents server writes vault credential secrets. It doesn't divide access among groups: the server's one identity can read everything beneath it. When two groups must be kept from each other's credentials, run a deployment for each group. Every such deployment gets a prefix of its own, or a key vault of its own on Azure Key Vault, plus a separate identity.